**Worked example: API keys under a maximum expiration policy in the Claude Console**

Suppose an organization has a maximum expiration policy of 7 days, meaning that 7 days is the longest lifetime allowed for a new API key. A developer there creates a key in the Claude Console. Because a policy exists, the Console limits the preset lengths and any custom duration to the policy maximum, so a 30-day lifetime is out of reach. Never, the choice that would leave a key without an end date, is unavailable.

The developer picks a custom duration of 2 days. Anthropic emails a key's creator as expiration approaches, but keys with a lifetime under 7 days are excluded from that warning. This 2-day key will expire without any email being sent. A colleague who creates a key with a full 7-day lifetime is not in the excluded group, and as that key's creator, the colleague is the person who receives the email.

The same team also has keys it made before expiration dates were introduced in the Claude Console. The introduction of the feature left those existing keys as they were.

An administrator who wants to confirm by API when the developer's key ends reads the `expires_at` field in the Admin API. Since no warning email is sent for the 2-day key, that field is a way to check its end date ahead of time.